**Some of our Claude traffic is US-only and some is global. Can I see how much each one costs us?**

Yes. The Claude Platform Usage and Cost Analytics API can track usage and costs by inference geo, the setting that determines where model inference runs. Its two available values are `"us"` and `"global"`.

That breakdown is useful because the two are priced differently. On Claude 4.6 and later models, requests with `inference_geo: "us"` cost 1.1x the standard rate for input tokens, output tokens, cache writes and cache reads, while `"global"` requests use standard pricing. Those rates apply on the Claude API, Claude Platform on AWS and Claude Models on Google Cloud (Anthropic managed).